**Q: I want the actual content of one plugin version from our organization. Which Go method fetches it, and what struct does it decode into?**

The method is `client.Beta.Organization.Plugins.Versions.Download`, in the beta part of the Anthropic Go SDK, and it doesn't decode into a typed struct. It calls GET /v1/organizations/plugins/{plugin_id}/versions/{version}/content and gives you a raw `*http.Response` and an error. By contrast, `Versions.Get` returns a typed `*anthropic.BetaPluginVersion`.

Watch the argument order: after the context comes the version string, not the plugin ID, followed by `anthropic.BetaOrganizationPluginVersionDownloadParams`.

```go
// params is an anthropic.BetaOrganizationPluginVersionDownloadParams
resp, err := client.Beta.Organization.Plugins.Versions.Download(ctx, version, params)
// resp is an *http.Response
```